A developer building a help desk for a furniture store wants every chat to begin with Claude already knowing the store's background and rules. His prototype pastes those instructions in front of each customer message.

The Python Streamlit app in Anthropic's customer support example places them once, at the start of the history. When the session has no `messages` yet, it creates two turns: the task instructions as a user message, and a brief assistant reply, "Understood".

```python
import streamlit as st
from chatbot import ChatBot
from config import TASK_SPECIFIC_INSTRUCTIONS

if "messages" not in st.session_state:
    st.session_state.messages = [
        {"role": "user", "content": TASK_SPECIFIC_INSTRUCTIONS},
        {"role": "assistant", "content": "Understood"},
    ]

chatbot = ChatBot(st.session_state)
```

`ChatBot`, the example's wrapper class around the Anthropic SDK, receives the session state. It appends new turns to that list and sends the whole list to the Claude API.